**Audio faults and video faults compared: raw sending with the Zoom Meeting SDK for Windows**

A Windows application can act as a virtual camera (`IZoomSDKVideoSource`) or a virtual microphone (`IZoomSDKVirtualAudioMicEvent`) in a Zoom meeting. The Zoom plugin's "Send Raw Data (Virtual Camera & Microphone)" guide lists common problems for both, and four of them concern how the data is shaped or timed.

| Medium | Symptom | Cause given by the guide | Fix given by the guide |
|---|---|---|---|
| Video | Choppy video | Wrong timing | Match suggested FPS |
| Video | Wrong colors | BGR instead of YUV | Convert to YUV420 |
| Audio | Audio glitches | Wrong sample rate | Use 48000 Hz |
| Audio | Audio silent | Wrong chunk size | Use 640 byte chunks |

Two rows are about rates, but the right value comes from different places. For video, the target is whatever frame rate (FPS, frames per second) the SDK suggests, so stutter is cured by following that suggestion. For audio, the guide names a fixed number: glitches go away by using a sample rate of 48000 Hz.

The other two rows are about the form of each piece of data. A video frame left in BGR channel order shows incorrect colors until it is converted to the YUV420 format. An audio chunk of the wrong size yields silence, and the guide's answer is to send 640 bytes at a time.

The two audio symptoms therefore point to separate settings. Glitching directs a developer to the sample rate, while silence directs a developer to the chunk size.